The incident response agent that Anthropic built was judged on blast radius (the scope and severity of harm if it became misaligned) and on observability. Deputy CISO Jason Clinton writes in his CISO's guide to agentic AI that the worst outcome the team could construct was some mildly sensitive log lines posted into an incident channel that was already locked down. Every action landed in Anthropic's SIEM, the system where security events are investigated, so anything unexpected would surface "in minutes, not weeks." The agent wasn't risk-free, but Anthropic was comfortable with the risk profile.